# Comparison: Four Customer Accounts of Claude on Agent Tasks

Anthropic's AI agents solutions page quotes four unnamed customers. Three discuss Claude Fable 5.2 and one discusses Claude Opus 5.6. Each row reports that customer's own account.

| Model | Kind of work | What the customer reported |
|---|---|---|
| Claude Fable 5.2 | New, ambiguous systems | The model figures out how to work within systems it has never seen. |
| Claude Fable 5.2 | Long-running projects | Projects pushed along for weeks with other models were finished and approved by teammates in a few days. |
| Claude Fable 5.2 | A 10–12 hour security audit | About 170 reviewer agents were sent out, and the model returned a write-up, fix pull requests and a policy proposal. |
| Claude Opus 5.6 | A credit committee review eval task | From a one-line prompt, the model read a loan's full amendment chain, including an amendment filed only as an exhibit. |

The accounts stress different qualities. The first customer compared Claude Fable 5.2 to an incident commander that dispatches faster models for quick signals and coordinates, which lifts that burden from the operator. The second said it understood the intent behind every prompt and that humans reviewing its code had less to say. The audit customer said it works until the job is actually complete, praised its self-correction and honesty about gaps, and would use it at high effort over their current setup for long unattended audits and doc-heavy work.

Only the fourth names an earlier model: Claude Opus 5.6 caught disagreements between the company's filings and the credit agreement, details that Opus 5.5 missed.